**Q: I figured that if my MCP client crashes mid-task, I just lose track of the work and have to call the tool again. Is that how it goes?**

It doesn't have to be. SEP-2663, the MCP Tasks Extension proposal (created 2026-04-27, status Final), says clients SHOULD persist task IDs to durable storage so that polling can resume after a crash or restart. Save the `taskId` when the server returns it, and after restarting, send `tasks/get` with that ID again.

The proposal also says when polling ends: clients SHOULD continue until the task reaches a terminal status or until they invoke `tasks/cancel`. One limit applies: the server may discard a task after its time-to-live, `ttlMs`, elapses. SEP-2663 is a historical record, and the current MCP specification is authoritative.